A managing editor at a trade magazine reads the standing guidance that Claude has in the newsroom's Slack channel and finds paragraphs that nobody on her desk wrote. She asks Kwame, who maintains the company's Terraform, where the extra text comes from.

Kwame reads `items.sources.instructions` in the `anthropic_beta_claude_tag_slack_channels` data source of the Anthropic Terraform provider (public beta). It is a list of every settings level that contributes text to the channel's `instructions`, broadest first, in the order the text is joined. The list is empty when no level contributes.

Each entry has the same six read-only members as `items.sources.guest_policy`: `default`, `slack_channel`, `slack_default`, `slack_grid_channel`, `slack_parent_channel` and `slack_workspace`.

```hcl
data "anthropic_beta_claude_tag_slack_channels" "newsroom" {
  slack_workspace_id = "T0123ABCD"
  slack_channel_id   = "C0456EFGH"
  include_inherited  = true
}

output "instruction_levels" {
  value = data.anthropic_beta_claude_tag_slack_channels.newsroom.items[0].sources.instructions
}
```